Claude Desktop's EDR install events tell an OpenTelemetry collector what Claude's virtual machine (VM) reported about installing an endpoint detection and response sensor. They are not proof that a sensor is protecting a device. A `lam_vm_edr_extension_install_completed` event means only that the package's `install.sh` exited 0 at that start; it says nothing about what the script did or whether the sensor still runs. Most event attributes come from the VM describing itself, and root in the VM can report anything.